Whenever a recipe-costing plugin update misbehaves, a restaurant group's developer digs the old files out of a backup and uploads them again as a new release. The version history is now full of duplicates.

Re-uploading is unnecessary, because the Claude Enterprise Plugins API keeps each upload as an immutable version and lets him choose which one members are served. He finds the earlier version with `GET /v1/organizations/plugins/{plugin_id}/versions`, then sends `POST /v1/organizations/plugins/{plugin_id}` with `served_version_id` set to it. Rolling forward later is the same request with a newer version.

Choosing a version this way pins the plugin for good: `served_version_pinned` becomes `true`, and later API uploads are not served until someone chooses them. The call requires an Enterprise Admin API key, accepts `write:plugins`, and works on organization-owned plugins; for a member-owned plugin it returns `403`.